**Q: Why all the status messages during a prior auth intake? It seems chatty to announce every lookup.**

The messages are deliberate. The Intake & Assessment subskill of the Prior Authorization Review skill, in Anthropic's anthropics/healthcare repository, tells Claude to display notifications around its MCP connector and WebFetch calls: a note beforehand on what is being queried, and a brief summary of findings afterward. It gives four reasons. First, the notifications create an audit trail of all data sources. Second, they show the thoroughness of the review process. Third, they make the decision-making transparent. Fourth, they highlight MCP capabilities to the user.